An Android studio making a hiking app asks its agent to compile a shared Java module with Maven. The repository host is on the allowed list, but the build can't fetch one dependency. The studio runs self-hosted Claude Managed Agents and recently turned on the egress gateway.

This is a known limit of the gateway, and the host list isn't the cause. Once `cma-egress` is on, a sandbox reaches the internet only through that proxy. Sandboxes find the proxy through `HTTPS_PROXY` and related variables, so a program has to read them to get out. Java tools such as Maven and Gradle don't read those variables, and they reach nothing as a result.

Adding more entries to `egress.allowed_hostnames` won't change that outcome, and moving the build from Maven to Gradle runs into the same limit.